The `clear_thinking_20251015` strategy of the Claude API's beta context editing feature controls how `thinking` blocks from earlier assistant turns are preserved. When a request leaves it out, a per-model default applies. All prior thinking is kept on Claude Opus 4.5 and later, Claude Sonnet 4.6 and later, Claude Haiku 5.5 and later, and every Fable and Mythos model.